**Q: I've used the Message Batches API for a while but never understood two of the timestamps, `archived_at` and `cancel_initiated_at`. What do they tell me?**

Both are nullable RFC 3339 datetime strings on the Message Batch object. The `archived_at` field marks the time at which the batch was archived and its results became unavailable, so a value there tells you that the results can no longer be obtained. The `cancel_initiated_at` field marks the time at which cancellation of the batch was initiated. It is specified only if cancellation was initiated and is null otherwise. Note that it records the start of cancellation; the time at which processing finished is held in a separate field, `ended_at`.